**Amazon Bedrock Messages API, not bedrock-runtime. Which models can summarize old turns and keep the tail?**

Eleven models can. The feature is keep-tail compaction, a beta (`compact-2026-09-04`) in which older turns are summarized and recent turns follow the summary word for word. On Amazon Bedrock's Messages API it covers Claude Fable 5.1, Claude Mythos 5.1, Claude Fable 5, Claude Mythos 5, Claude Opus 5.5, Claude Opus 5, Claude Opus 4.8, Claude Opus 4.7, Claude Sonnet 5.5, Claude Sonnet 5 and Claude Haiku 5.5.

Don't borrow the bedrock-runtime list, since the two differ. Claude Fable 5.2, Mythos 5.2, Opus 5.6, Opus 4.6, Sonnet 5.6 and Sonnet 4.6 are listed for bedrock-runtime only among the two, while Claude Mythos 5 is listed only for Amazon Bedrock.